**How to take a Claude Code hook from first draft to a debug session**

The README for the hook-development scripts in the plugin-dev toolkit (anthropics/claude-plugins-official) lays out a typical workflow of seven steps. The commands below assume a plugin directory named `my-plugin`.

1. Write the hook script.
   ```bash
   vim my-plugin/scripts/my-hook.sh
   ```
2. Lint it. `hook-linter.sh` looks for common issues and best-practice violations. Its usage is `./hook-linter.sh <hook-script.sh> [hook-script2.sh ...]`, so it also handles several files, as in `./hook-linter.sh ../examples/*.sh`.
   ```bash
   ./hook-linter.sh my-plugin/scripts/my-hook.sh
   ```
3. Create test input. The `--create-sample <event-type>` option of `test-hook.sh` generates a sample for the event type you name, here `PreToolUse`. Edit the resulting file as needed.
   ```bash
   ./test-hook.sh --create-sample PreToolUse > test-input.json
   ```
4. Test the hook. Passing `-v` (long form `--verbose`) shows detailed execution information. The timeout is 60 seconds unless you change it with `-t N` or `--timeout N`, as in `./test-hook.sh -v -t 30 my-hook.sh test-input.json`.
   ```bash
   ./test-hook.sh -v my-plugin/scripts/my-hook.sh test-input.json
   ```
5. Add the hook to the plugin's configuration file by editing `my-plugin/hooks/hooks.json`.
6. Validate that file. `validate-hook-schema.sh` takes the path of a `hooks.json` file and checks it for correct structure and common issues.
   ```bash
   ./validate-hook-schema.sh my-plugin/hooks/hooks.json
   ```
7. Test the hook in Claude Code itself.
   ```bash
   claude --debug
   ```

Steps 2 through 4 deal with the script alone, before it appears in the configuration. Steps 5 and 6 deal with `hooks.json`, and the last step moves the testing into Claude Code.